**Is there a built-in way to stop a Claude Managed Agents session from spending past a number I choose? Euros would be ideal.**

There is a built-in cap, but `USD` is the only currency it accepts. Pass the optional `budget` field when you create the session in the Managed Agents beta (header `managed-agents-2026-04-01`). It is a hard limit on the session's spend at list prices.

```json
{
  "agent": "agent_abc123",
  "environment_id": "env_abc123",
  "budget": {
    "type": "limit",
    "max_list_cost": { "amount": "2500", "currency": "USD" }
  }
}
```

This request caps the session at $25.00, because `amount` is an integer string in cents. Decide before you create the session: a later session update can change or remove a budget, but it cannot add one to a session that has none.